A support engineer at a logistics firm gets a message from a team lead: is the plugin that the firm owns actually meant for our staff, and which setting was created last? The engineer wants to look before changing anything.

The Claude API endpoint for this is List Plugin Installation Settings. It returns the installation settings of an organization-owned Plugin, and those settings are what say which members the Plugin is for. The request is a `GET` with the Plugin's identifier in place of `{plugin_id}`:

```
GET /v1/organizations/plugins/{plugin_id}/installation_settings
```

The list is ordered with the most recently created setting first. That order answers the team lead's second question, because the newest setting is the one at the top of the results.